**Q: I'm a new clinical professor, and we turned on the formal queue in the Claude for Law School Clinics plugin. When I open it, what will I actually be looking at?**

The default view of the supervisor-review-queue skill is called "What's waiting". At the top it gives the number of pending items and the age of the oldest one in hours. Two tables follow, one for deadline-sensitive items and one for standard items, with the same columns: ID, type, client, student, why flagged and waiting.

Last comes a breakdown by student, meant to help you spot patterns such as who is queueing a lot of work or who might need a check-in. When you review a single item, the skill shows its full content, the reason it was flagged and the student's notes.